**What's the absolute cheapest model for Claude batch jobs, and is there a catch?**

Claude Haiku 5.5 has the lowest rate in the Message Batches API: $0.05 / MTok input and $0.25 / MTok output, where MTok means one million tokens. The catch is prompt length. That rate holds only for prompts up to 100,000 tokens, and prompts over 100,000 tokens are billed at $0.25 / MTok input and $1.25 / MTok output, five times as much.

The higher tier is still below the older model's price. Claude Haiku 4.5 costs $0.50 / MTok input and $2.50 / MTok output in batches, so a long prompt on Claude Haiku 5.5 is charged at half the Claude Haiku 4.5 rate.